Raj, an IT administrator, keeps a spreadsheet of Slack channels listed by values like `C0456EFGH`. He was about to paste one into a request URL to check that channel's Claude settings.

That is a different identifier from the one Claude Tag's Get Slack Channel endpoint expects. The path of this beta Claude API endpoint, `GET /v1/organizations/claude_tag/slack_channels/{id}`, takes the channel identifier that starts with `slch_`. In the example response, values in the style of Raj's spreadsheet appear in a nested `slack` object, separate from the top-level `id` field:

```json
"slack": {
  "channel_id": "C0456EFGH",
  "workspace_id": "T0123ABCD"
}
```

Raj should request the channel by its `slch_` identifier, then compare `slack.channel_id` and `slack.workspace_id` in the response with his spreadsheet to confirm the match.